An API key that isn't scoped to a single workspace means your Rust code must tell the Claude API which workspace to use. The beta Rust SDK offers two ways. At the client level, use `anthropic::ClientBuilder::from_env().default_header("anthropic-workspace-id", id).build()?`, keeping in mind that the Admin API refuses the `anthropic-workspace-id` header. At the request level, call `.workspace_id("wrkspc_...")` on the params of every request.